**Append-only conversations on Claude Opus 5.6**

A Messages API conversation on Claude Opus 5.6 may grow only at its end. The rule is enforced through thinking blocks, the `thinking` content blocks that a response can contain. Whenever a request returns one of these blocks to the API, a prefix check confirms that everything ahead of the block is as it was: the `system` prompt, the `tools`, and the earlier messages. If any of these changed, the default result is a 400 error saying that the block is "bound to a different conversation".

Whether this is new to an application depends on the model it ran on before:

| Previous model | What happens there when earlier turns are edited |
|---|---|
| Claude Opus 5.5, Claude Sonnet 5.5 | The same request might return no error. |
| Claude Opus 5, 4.8, 4.7, 4.6, 4.5, 4.1, Claude Sonnet 5 | The check doesn't run. |
| Claude Sonnet 5.6 | The rule is the same as on Claude Opus 5.6. |

Code coming from Claude Sonnet 5.6 has one more point to respect: earlier turns must also stay unchanged when a conversation switches models.

The thinking blocks themselves need the same care as the text around them. Each one goes back in the position where it first appeared. That includes empty blocks, and it includes progress updates, which are the `thinking` blocks that hold text written between tool calls.

Message Batches behave differently from ordinary requests. On Claude Opus 5.6, a batch item that fails the prefix check receives no error by default, and the API can drop the failing thinking blocks instead. An error-free batch therefore doesn't show that the history was left unedited.